An error from the worker inside a container asks for the environment key. The developer, who maintains a sheet-music transposition agent, had deliberately left that key out and is tempted to add it back.

Adding it is the wrong fix. In a self-hosted environment for Claude Managed Agents (beta), `ANTHROPIC_ENVIRONMENT_KEY` gives access to every session, so a per-session container runs on `ANTHROPIC_WORK_SECRET` alone. That mode has minimum versions:

| Worker | Minimum version |
|---|---|
| `ant` CLI | 1.32.0 |
| Python SDK | 1.5.0 |
| TypeScript SDK | 0.125.0 |
| Go SDK | 1.72.0 |

The developer checks two things. One is the CLI or SDK version installed in the container image. The other is whether the container received the secret, which comes from `work.secret`; `ant beta:worker poll --on-work` does not set it for the script it spawns. The secret must not be logged while checking.